A mobile dog groomer tracks her income in a notebook and has never paid for accounting software. She wonders whether an assistant can help her at all, or whether it will insist she buy something first. In Anthropic's small-business plugin for Claude, the connector neutrality rule (`shared/connector-neutrality.md`) covers this case. When the owner has no tool in a category such as bookkeeping, the recipe's zero-connector path runs, which is the route that works without a linked tool. The plugin's README says every skill still works from a CSV export, a pasted email, an uploaded PDF or plain conversation. Only the category gets named, with no product name attached. The rule's sample wording is "when you pick a bookkeeping tool, connect it and this gets deeper." The reason is that the plugin never decides which vendor an owner should have.